Route notes from a delivery fleet's Claude-powered dispatch assistant are finally accurate, thanks to a `/claude-api hillclimb` run aimed at quality. Dispatchers still complain about waiting for replies, and the monthly bill worries the owner.

Two follow-up workflows fit. When the hill-climb's goal was neither cost nor latency and either still matters, the final report names `/claude-api cost-optimize` for spending or `/claude-api latency-optimize` for response time.

They differ from a hill-climb in where they begin. A hill-climb works from the eval's failures, whereas `/claude-api cost-optimize` starts from where the money goes and `/claude-api latency-optimize` starts from where the time goes. The existing eval keeps a job in both: it checks that quality holds. The fleet's developer can reuse the dispatch eval to confirm that faster or cheaper notes remain correct.